The noise floor of an eval, the run-to-run variation that a real effect must rise above, guides how rounds are spent in an example approach to hill-climbing a Claude-powered app, the loop of editing the app and rerunning a fixed eval. Rounds go only to changes large enough to show above it: a rewritten section or a new rule qualifies, a reworded line does not. Early rounds vary the lever being pulled, trying tool descriptions, the system prompt and `effort`, to locate the headroom.